How much does caching save on a service that handles caching for you? Anthropic answered by repricing one set of recorded token counts instead of running two configurations. For Claude Haiku 5.5's run of 79 scripted agent tasks on October 7, 2026, charging all input tokens at the uncached input price came to 1.7 times the cached cost of each session priced alone. Repricing was used because those tasks ran on Claude Managed Agents, which does its own prompt caching, so the 1.7 caching factor contrasts prices, not settings.